**Latency that grows with the length of a list**

With traditional tool use, calling a tool once per item means passing through the model once per item: N regions cost N model round trips. A supported model such as Claude Sonnet 5 can avoid this on the Claude API by putting all the calls in one script, so a single model round trip covers the whole list. The script runs in a code execution container and needs tool version `code_execution_20260120` or later. This use of programmatic tool calling is called batch processing with loops.